**Q: What do anthropic-sdk-python reviewers look for around tests and duplicated code?**

Three findings in the repository's REVIEW.md apply, and each is reported as Important:

1. A fix made to one copy of logic that exists more than once, leaving the other copies unfixed.
2. A behavior change with no test that fails before the change and passes after it. A test that passes both ways does not meet this requirement.
3. A hand-written list of fields, variants or names that generated code also carries, where a missed member would cause a bug, with no tripwire test (a test that catches a member missing from the list).

The third finding is conditional: it applies only when missing a member would actually cause a bug.